Leaving `server.api_key` (`CMA_SERVER__API_KEY`) unset is allowed on a self-hosted Claude Managed Agents server whose `store.backend` is `memory`, the default store. The setting holds the server API key and has no default value. When it is missing, the server does three things: it generates a key, saves the key in a file, and logs the path of that file. This behavior belongs to the `memory` store. With `postgres`, the key is required unless `auth.refuse_server_api_key` is `true`.